# Handoff memo: the relay and the iOS client

To the server and mobile teams: this memo divides responsibilities for our iOS 27 app, which talks to Claude Sonnet 5 through Claude for Foundation Models. That Swift package is in beta, and its APIs might change during the beta.

**Mobile team: routing.** Production builds carry no key. They use `.proxied`, with `baseURL` set to our relay:

```swift
ClaudeLanguageModel(
  name: .sonnet5,
  auth: .proxied(headers: ["X-App-Token": "..."]),
  baseURL: URL(string: "https://api.example.com/claude")!
)
```

The dictionary of headers goes out with each request. Should the relay ever stop needing them, pass an empty dictionary, `[:]`.

**Server team: the relay.** Expect standard Messages API requests. For each one:

1. Authorize the caller using the headers the app sent.
2. Add the Claude credential as `Authorization: Bearer <credential>`. Either a Workload Identity Federation access token or a Developer API key is valid here.
3. Forward to `https://api.anthropic.com`.

**Mobile team: errors with a framework shape.** The package converts some Claude API errors into cases of Apple's `LanguageModelError`:

| Condition | Case |
| --- | --- |
| Rate limit (HTTP 429) or overloaded (HTTP 529) | `.rateLimited` |
| Request runs past the configured timeout | `.timeout` |
| Request over the API's size limit (HTTP 413), or an invalid request whose message contains the word `context` | `.contextSizeExceeded` |

On `.rateLimited`, the common choices are to answer that turn with `SystemLanguageModel` (Apple's on-device model), queue the request, or show a retry control.

Do not count on `.contextSizeExceeded` for a prompt that is merely too long. The usual error for that arrives as a type the package doesn't make public and needs a general `catch`.